The `mcp-client-2026-09-15` flag takes the place of `mcp-client-2025-11-20` in multi-turn code that uses Claude's MCP connector (beta) to call tools on a remote MCP server, and it pins the server's tool list. It has to be sent on every request. The Claude API and Claude Models on Google Cloud (Anthropic managed) offer it. In Python:

```python
client.beta.messages.create(
    model="claude-opus-5-6", max_tokens=1024,
    betas=["mcp-client-2026-09-15"],
    mcp_servers=[{"type": "url", "url": "https://example/sse", "name": "example-mcp"}],
    tools=[{"type": "mcp_toolset", "mcp_server_name": "example-mcp"}],
    messages=[...],
)
```